# One session, step by step, on an openshell-policy sandbox host

This walkthrough follows a Claude Managed Agents session through the `openshell-policy` architecture in anthropics/claude-quickstarts. The ceiling is the most network access a kind of agent may hold, and the policy owner signs it as `ceiling.yaml`.

1. **Creation.** A client on the operator side creates the session with the operator's own API credential.
2. **Claim.** On the sandbox host, `start.sh` runs `ant beta:worker poll`, which claims work with the environment key. The host holds that key and the gateway client certificate.
3. **Profile.** `../openshell/on-work.sh` runs with `dispatcher/hook.sh`. The profile comes from the environment, as the operator mapped it, so the session's creator cannot pick a wider one. `profiles.<p>.agents` lists who may run there; left empty, it lets any agent sent to that environment run under its profile.
4. **Admission.** If web tools or MCP servers were turned on for this one session, `admit` reads the resolved agent and refuses. A change made after admission is missed until the next work item.
5. **Proof.** `openshell-prover` proves that the starting policy is a subset of the ceiling.
6. **Sandbox.** The OpenShell gateway provides one sandbox for the session. Inside are a supervisor with an L7 proxy (Landlock, seccomp, OCSF events), the agent's bash and file tools, and `ant beta:worker run`. The worker holds only the session token, passed on stdin by `on-work.sh`, and reaches only the session's own API routes.
7. **Proposals, when on.** The tools send proposals to the supervisor via `policy.local`. `agentpolicy grow`, the reviewer service, has the prover prove each candidate a subset of the ceiling as it approves or rejects pending proposals at the gateway. It can optionally use a reviewer session on the Managed Agents API.

The audit collector, `agentpolicy collect-audit`, also runs on the host.